Where does the Gong access key and secret get applied when Claude calls Gong's HTTP API from a Claude Tag channel? The injection happens outside the sandbox, at the network boundary, rather than inside the sandbox. The part of the system responsible for injecting the Gong connector's credential at that point is called the Agent Proxy.